**Worked example: allowing plugins, documentation lookups, and artifacts in a Claude Code self-hosted environment**

A platform team on an Enterprise plan runs Claude Code cloud sessions on its own runners, using the self-hosted environments public beta (also offered on Team plans). There is no self-hosted Agent Proxy, and `api.anthropic.com` and the git host are already allowed. The team now works through the optional hosts.

*Plugins.* Developers want plugins from the official Anthropic marketplace, which makes `downloads.claude.ai` a session-runtime need. Without marketplace installs, that host matters only at install time, when the native installer installs or updates Claude Code on the host. The team also allows `storage.googleapis.com`, which supplies the install counts and metadata displayed in `/plugin`.

*Packages.* Installing a plugin calls for `registry.npmjs.org`, both for npm-source plugin packages and for a plugin's Node.js dependencies. MCP servers launched with `npx` need it as well. Sessions also install dependencies to run tests, so the team opens the port of its internal package mirror; allowing the registries themselves on 443 would be the alternative.

*Documentation.* The built-in claude-code-guide agent and pre-approved WebFetch requests use `code.claude.com` and `claude.com`. Blocking them would affect documentation lookups and nothing else. The team allows both.

*Artifacts.* `*.frame.claudeusercontent.com` is needed only when the Artifact tool is available for sessions in the organization, and defaults vary by plan. The team doesn't want the tool, so it sets this on the runner, which keeps the tool disabled whatever the organization setting says:

```bash
export CLAUDE_CODE_DISABLE_ARTIFACT=1
```

The added public hosts are:

```text
downloads.claude.ai:443
storage.googleapis.com:443
registry.npmjs.org:443
code.claude.com:443
claude.com:443
```